The system prompt line `Think the problem through before you answer.` pays off differently at each effort level on Claude Sonnet 5.5, for multistep tasks answered through structured outputs with adaptive thinking. At `high`, accuracy climbs close to the `xhigh` result while output tokens rise only modestly. At `medium` and `low`, accuracy also goes up, yet it stays below what Claude Sonnet 5.5 achieves at `high`, and the added output tokens are more substantial. The line belongs at the end of the system prompt.